A measurement script that wraps up in roughly a minute, and a test suite divided into independent pieces that execute together within one tool call, are what Claude Opus 5.6 is asked to produce after a slow command. A longer script run is allowed when reliability demands it. The model may not skip checks or run the slow ones less often, and it may not gain time by risking an overloaded computer, a damaged project, or weaker results. All of this comes from the slow-command reminder, which an application sends as a system message.